Anneliese builds a C# weather tool for Claude on a laptop whose regional settings write decimals with a comma. Her coordinates are `double` values, and she is wary of pasting them into a web address where a comma also separates latitude from longitude.

The weather server in the C# version of the Model Context Protocol (MCP) server tutorial does not leave this formatting to the machine's settings. Its `GetForecast` tool, the function Claude calls to get a forecast for a location, builds the National Weather Service path with the invariant culture:

```csharp
var pointUrl = string.Create(CultureInfo.InvariantCulture, $"/points/{latitude},{longitude}");
```

The file includes `using System.Globalization;` for `CultureInfo`. The resulting `pointUrl` is the path of the tool's first request, sent to the base address `https://api.weather.gov`. Anneliese replaces her plain interpolated string with this `string.Create` call, passing `CultureInfo.InvariantCulture` as the first argument.